The `workflows/` folder of a Claude Code plugin holds workflow `.js` files. Each begins with a `meta` block and continues with a script body that orchestrates several subagents. In `my-plugin`, this one runs as `/my-plugin:audit-routes`:

```javascript
export const meta = {
  name: 'audit-routes',
  description: 'Audit every route handler for missing auth checks',
}

const found = await agent('List every .ts file under src/routes/.', {
  schema: { type: 'object', required: ['files'], properties: { files: { type: 'array', items: { type: 'string' } } } },
})

const audits = await pipeline(found.files, file =>
  agent(`Audit ${file} for missing authentication checks.`, { label: file }),
)

return audits.filter(Boolean)
```